**The default 5-minute cache TTL**

The 5-minute TTL (time to live) is the default for prompt cache entries on your own turns in the Claude Agent SDK when you authenticate with an API key or run on Amazon Bedrock, Google Cloud's Agent Platform, Microsoft Foundry, or Claude Platform on AWS. It matters for workloads made of many short sessions that share a system prompt and context. When more than 5 minutes pass between those sessions, the cache expires and each new session pays full input price.